An engineer at a sports analytics firm is comparing five ways to buy Claude for a match-report generator. Her sheet applies the same ten percent markup for US processing to every column.

That markup belongs in three of them. The data residency price, 1.1x the standard rate for `inference_geo: "us"` (US-only inference) on Claude 4.6 and later models, holds on these platforms:

- the first-party Claude API
- Claude Platform on AWS
- Claude Models on Google Cloud (Anthropic managed)

The other two columns are partner-operated platforms: Claude Models on Google Cloud (Google managed) and Amazon Bedrock. They have their own regional pricing, which she needs to use for those columns. On those two, `inference_geo` is not applicable, since the endpoint URL or inference profile determines the inference region.